During sprint planning for a gardening-advice app, someone estimates three days to "wire up" the marking of Claude's answers as AI-generated: a new request option, plus a parser for whatever comes back in the response.

The estimate can drop to a short check. Anthropic's text watermark is carried by text from supported Claude models and platforms, and developers don't need to change their requests or their response handling for it.

One exception deserves the check. It concerns teams that rely on the watermark and set the sampling parameters `temperature`, `top_p`, or `top_k`. On Claude Opus 4.6, Claude Sonnet 4.6, Claude Opus 4.5, Claude Sonnet 4.5, Claude Haiku 4.5, and Claude Opus 3 (model access on request), such a team should omit all three, since a non-default value for any of them means the output might not carry the watermark.